**Resumption of paused code**

Resumption is the stage of programmatic tool calling that follows your tool result. On the Claude API, with code execution tool version `code_execution_20260120` or later, the code in the container carries on from the point where it paused and processes the value you returned. The response to that request takes one of two forms. It can pause again with more programmatic `tool_use` blocks, meaning tool calls made from the code. It can instead complete the code execution, which lets Claude continue the turn.